All that reaches the error tracker of a crossword-hint app is the text of each exception, and its developer wants to group failures by where the conversation was altered. The Claude API's 400 in `error` mode (`prefix_mismatch_behavior` set to `"error"`, beta header `thinking-binding-controls-2026-08-01`) suits code that never sees headers, because it carries the diagnosis in its wording.

On a preserved-thinking model such as Claude Sonnet 5.5, the message first says that a `thinking` block is bound to a different conversation. It usually ends with one sentence naming the first changed path:

```text
Content that preceded this block when it was created is missing from this request, starting at `messages.2`.
```

That sentence varies with the kind of edit and is sometimes absent. A pattern matching only this wording will miss cases, so the grouping needs a bucket for messages that name no changed path.